Finding relevant information quickly, drafting documents, analyzing structured legal data and adapting to different practice areas and case types are jobs that one legal platform assigns to three Claude-based features. The first two fall to assistant tools, structured data is handled by tabular review, and the adaptation comes from agentic workflows (work carried out by AI agents). According to Anthropic's customer story, the platform belongs to Legora, which has built Claude into its whole legal technology stack.